A customer-managed encryption key (CMEK) on Claude Enterprise encrypts chat content, including skills and plugins, along with chat attachments and project attachments. The key also covers chats in the unified Claude experience, which brings chat and Cowork together, on the web, in Claude Desktop and in the mobile apps. Backups and snapshots inherit the key. Skills supplied by connectors have two exceptions: cached skill lists and saved skill approvals stay under Anthropic's key.